Before approving a build plan, a QA lead at a pet supply company wants to check that the list of safeguards is complete for both of the assistants being proposed: one for customers, one for the staff who run the store.

The plan that `/scaffold-commerce-agent` plays back (a command of the commerce-builder Claude Code plugin in `anthropics/commerce-agents`) has a line for gates. For a commerce agent it names four: fencing, provenance, caps and the prompt-stability test. A merchant agent, which serves an operator and whose writes are staged changes that the host applies, adds three more: guardrails, host approval and the approval surface. The approval surface is where a change gets approved, such as a portal button, a console prompt or a review queue. With both roles built, each plan line appears once per agent, so the lead expects four items for shopping and seven for the merchant agent.